A trained-in schema is a tool signature on which Claude has been optimized through thousands of successful trajectories. On the Claude API, the published schemas for `memory`, `bash`, `text_editor`, `computer` and `browser` are trained-in, so each is the interface that Claude already expects. Claude calls them more reliably and recovers from errors more gracefully than it would with a custom tool that does the same thing. A homemade duplicate gives up that benefit.